**Forum answer: "My filtered Activity Feed query shows no logins for one organization"**

> I call the Compliance API Activity Feed with our parent organization's key and narrow it to one linked organization. Our sign-ins aren't in the results. Is the filter broken?
>
> ```bash
> curl --fail-with-body -sS -G \
>   "https://api.anthropic.com/v1/compliance/activities" \
>   --data-urlencode "organization_ids[]=$ORG_ID" \
>   -H "x-api-key: $PARENT_KEY" \
>   -H "anthropic-version: 2026-10-21"
> ```

Your filter works as designed. A sign-in, a sign-out, or one of a few setting changes is written a single time, for the parent organization. Each linked organization that the event concerns gets a separate *copy*, which has a different `id` from the original and names the receiving organization in `organization_id`. Copies exist so that a key limited to one organization has something to read.

A parent key is never given copies, and naming organizations in `organization_ids[]` does not change that. You have two ways forward:

1. Keep the parent key and drop `organization_ids[]`. You then read the originals. This key is also the only kind that returns account-level activities, the ones tied to a member's account with a `null` `organization_id`.
2. Switch to a key restricted to that linked organization. It returns the organization's copies, sign-ins and sign-outs among them, in place of account-level activities.

If you take the second route, expect copies of ten types and no others: `sso_login_succeeded`, `magic_link_login_succeeded`, `social_login_succeeded`, `user_logged_out`, `sso_login_failed`, `magic_link_login_failed`, `org_sso_toggled`, `org_domain_sso_enforcement_updated`, `org_connector_domain_guard_updated`, and `org_compliance_api_settings_updated`. Check your time window as well. Nothing that happened before December 2026 has a copy, because copies are not created retroactively.